**A passing smoke test proves too little**

A screenwriting partner app holds its chats on the server and plans a feature that condenses old drafts on request. The developer adds the `compact-2026-09-04` beta header, sees ordinary turns succeed, and concludes that the two features combine. The first real condense call returns a 400.

The chats are message threads (Claude API beta, header `message-threads-2026-08-12`), and the new feature is compaction on demand. Threads tolerate its header but not the feature. Any request that includes `thread` is rejected with a 400 if it sets the `compaction` parameter. The same happens if it sends a `compaction` block that has a `signature`, a field that only compaction on demand adds. The header can stay. Requests that set `compaction` or carry a signed block must leave out `thread` and send the full conversation.